**I assumed `CLAUDE_CODE_MAX_CONTEXT_TOKENS` gets configured once on our LLM gateway and covers all our Claude Desktop users. Right?**

No, it is a device-level setting. The variable goes in the `env` block of Claude Code managed settings, and you set it on each device that runs Claude Desktop through the gateway:

```json
{
  "env": {
    "CLAUDE_CODE_MAX_CONTEXT_TOKENS": "500000"
  }
}
```

On a device that has it, the value replaces the 200K-token context window that a session would assume for a model ID that it doesn't recognize. Be careful during rollout, because new managed settings can replace Claude Desktop's policy, including the sandbox. The steps in "Add a key to Claude Code managed settings" are the ones to follow when you add the variable.